**Our hooks endpoint is healthy again. I re-saved the Inference hooks settings to nudge things along, so inspection should resume automatically, right?**

Unfortunately, saving had the opposite effect. Normally, after the Inference hooks circuit breaker trips, inspection comes back by itself once your endpoint again gives a valid allow or deny answer to Anthropic's test request, no sooner than 3 minutes after the trip. That automatic recovery is cancelled if an administrator saves the Inference hooks settings after the trip, even with nothing changed, or generates a new signing secret. In either case inspection remains off until an administrator re-enables it. So have an administrator re-enable Inference hooks inspection now; that step also ends a tripped state at any time without waiting for automatic recovery.